**Where does 463 come from in Anthropic's Claude Fable 5.2 coding results? I expected 478 SWE-bench Pro problems, graded identically for every model.**

Claude Fable 5.2 ran on a benchmark version whose grading containers have no network access. Without the network, the reference solution fails on 15 of the 478 problems used for the Claude Opus 5.5 comparisons, which leaves 463.

Grading was not identical across models. The Claude Fable 5.1 and Claude Opus 5.5 figures shown beside Claude Fable 5.2 were graded with network access, so the problem set is matched but the grading setup is not. Claude Fable 5.2's costs are also estimates, because the customer-style metering was applied to each attempt's token totals instead of to each request separately.